**Q: I assume Carvana's other teams only heard about Claude Tag through some formal rollout plan?**

That isn't how Anthropic's case study describes it. Claude Tag, the AI agent that the online car retailer Carvana runs inside Slack, spread organically across the company. Teams that used it shared their successful investigations in open Slack channels. Because those channels were open, people on other teams could see how Claude Tag worked, and they identified additional use cases for it. This matched what Carvana had wanted from the start: AI inside Slack, where entire teams could watch it work and jump in.